`/claude-api hillclimb`, run with the goal "Cut latency", tries different wordings of a Claude prompt against the project's eval, the test that checks output quality. It fits a particular stage of latency work on a Claude API application: the model and the effort setting have been settled, and prompt wording is what the developer wants to tune. `/claude-api latency-optimize` offers it once, after first explaining where wording can shorten the wait for the code in question and where it can't.